**Stopping Claude Code from repeating a mistake**

When Claude Code gets something wrong, record the lesson where Claude will find it later. A simple way is to finish your correction with "Update your CLAUDE.md so you don't make that mistake again," which lets Claude draft the rule, a task the Claude Code team says it does very well. For the whole team to contribute, keep those rules in one shared, git-tracked file at the root of the repository: `CLAUDE.md`.